**One API response per step in regular tool calling**

Fetching Q3 expenses took one Claude API response, checking custom travel budgets took another, and the final written analysis took a third. That was the pattern for `claude-sonnet-4-6` in the regular tool calling run of a Python tutorial that the Claude Cookbook published on November 24, 2025. When a task needs multiple tool calls, end-to-end latency falls if Claude writes code that invokes the tools in the Code Execution environment instead of passing through the model for every invocation. The feature that does this is Programmatic Tool Calling (PTC).